**The five steps of the Claude Code Level 1 workshop, in order**

Anthropic's workshop "Claude Code, Level 1: From Ticket to Pull Request" lists five hands-on steps. Each one is something attendees do themselves in Claude Code.

1. **Set the context first.** Attendees begin by cloning the repo and having Claude Code map it. After that, they set up a CLAUDE.md, a file holding their team's standards.

2. **Manage your context.** The second step looks at what fills the context window. Attendees also pick the right model and effort for the work.

3. **Plan, then build.** Before anything is built, the change is agreed on in plan mode. Claude Code then builds it and runs the tests.

4. **Write your first skill.** The skill that attendees write teaches Claude Code their team's pull request format. They put it to use by opening the pull request with it.

5. **Put checks in place.** Three checks make up the last step. Attendees run `/code-review`, build a subagent whose job is to review against their standards, and add a hook that blocks a bad push.

Team conventions come up three times in this sequence: as the standards written into the CLAUDE.md in step one, as the pull request format taught through the skill in step four, and as the standards the review subagent applies in step five.